A teammate asks Tomás, who maintains internal tooling at a logistics firm, what a particular access level in their Anthropic organization actually allows. Tomás has the role's ID but has been guessing from its label.

In the Anthropic TypeScript SDK, an RBAC (role-based access control) role has a nested `permissions` resource that answers this question directly. Tomás passes the role ID as the first argument and a params object as the second:

```ts
const permissions = await client.organization.rbacRoles.permissions.list(rbacRoleID, { ...params });
```

Here `client` is the SDK client. The call sends GET /v1/organizations/rbac_roles/{rbac_role_id}/permissions and returns an `RBACRolePermissionsPageCursor` holding the permissions of that role. If he needed the ID of another role, `client.organization.rbacRoles.list({ ...params })` would list the organization's roles.